The chat pane of a smart-thermostat company's coding agent treats every reply as either words for the user or a tool call, never both. Its developer is now adding support for slow test runs.

Async tools on the Claude Messages API produce mixed replies. In an example with `claude-opus-5-6`, the `run_tests` call `toolu_01` gets a running result, a `tool_result` with `status: "running"`. Claude then sends one assistant message with two blocks:

```json
{ "role": "assistant", "content": [
  { "type": "text", "text": "The tests are running." },
  { "type": "tool_use", "id": "toolu_02", "name": "wait", "input": {} }
] }
```

The `wait` call has an empty input and its own ID, `toolu_02`, distinct from `toolu_01`. The pane can show the text while the application leaves `wait` unanswered until the tests finish. This reply isn't the only possible one: Claude may call other tools instead, or end its turn with text alone. Claude Opus 4.8 and newer models support async tools.